**Activate External Storage on storage that is not pending**

The Claude API's beta Activate External Storage method, `POST /v1/organizations/external_storage/{external_storage_id}/activate`, verifies pending External Storage (a bucket in the organization's own cloud account that Anthropic writes inference data to) and makes it available. When the storage named in the path is already available, active or draining, the method behaves differently: it returns the storage unchanged and performs no check at all. A successful response for such storage therefore does not mean that a new verification took place.